**Will an Admin API invite buy a seat when we run out?**

*Before I automate Claude Enterprise invites, I need to know whether a runaway script could purchase extra seats. Also, where do I specify the tier?*

The script cannot buy seats this way. On a plan with a finite pool of purchased seats, creating an invite when none is free fails with a 400 error, and nothing is purchased. Have your code catch that 400 and report it. As for the tier, there is nowhere to specify it: `POST /v1/organizations/invites` accepts no seat or tier parameter. The seat is picked automatically from the lowest tier that still has availability, and the invite holds it while it is pending.